**Q: Claude for Outlook says "Your organization's gateway didn't allow this request (HTTP 401)." A 401 just means my login expired, so I should log out and back in, correct?**

Hold off on that. Some LLM gateways return 401 when a key or team isn't allowed to call the model. In that case logging out doesn't help, and logging out deletes your saved Outlook conversations.

On Foundry direct, the equivalent error starts with "Your organization's Foundry setup didn't allow this request (HTTP 401)." For either wording, select Copy error details next to the error. The `model` line gives the model ID that Claude for Outlook sent, and the text under `Raw error` gives the gateway's or provider's message. Ask your IT team whether your token may call that model.